**Q:** Something in our service is dragging, and I only have hunches about where. How can Claude help me find the culprit?

**A:** There are two routes, according to Anthropic's article "Optimize code performance quickly" from October 6, 2025. If you already suspect particular functions, paste them into Claude.ai, the browser interface, for immediate analysis. If you can't narrow it down, use Claude Code, the agentic terminal tool, to scan your entire codebase for performance issues. For large codebases, the article also suggests running Claude Code inside performance-critical directories such as `api/` or `core/`, which avoids analyzing static assets or configuration files that don't affect performance.